Staff at a stadium's lost-and-found desk type quick notes about handed-in items. The developer has been splitting Claude's prose replies on commas to fill a table, and wants typed fields.

Structured outputs on the Claude API take a JSON schema for the response. The available types are object, array, string, integer, number, boolean and null. Any of them may carry a `default`, and `required` is supported. One rule catches people: objects must set `additionalProperties` to `false`, and any other value returns a 400 error.

```json
{
  "type": "object",
  "properties": {
    "item": { "type": "string" },
    "section": { "type": "integer" },
    "claimed": { "type": "boolean", "default": false }
  },
  "required": ["item", "section", "claimed"],
  "additionalProperties": false
}
```

Because of that setting, only the listed keys can come back. Claude 5.5 and earlier models have some different rules and limits.